**Worked example: planning a scheduling service with `zoom-general`**

A team is building a service that creates Zoom meetings in large numbers. It uses the use-case index of the `zoom-general` skill, part of the partner-built Zoom plugin in anthropics/knowledge-work-plugins, to choose its reading.

*Authentication.* The service runs server-side jobs, so the team picks "Backend Automation (S2S OAuth)", where S2S means Server-to-Server and the credentials are account-level. Its backend will also process events, which points to "Server-to-Server OAuth with Webhooks". A multi-tenant SaaS app needing user-level OAuth would instead follow "SaaS App OAuth Integration". For scope and token mismatches, the team keeps "Token and Scope Troubleshooting" nearby.

*Meetings.* "Meeting Automation" covers creating, updating, and managing meetings programmatically, and "User and Meeting Creation" provisions users and schedules meetings in one flow. To pair REST retrieval with events, the team reads "Meeting Details with Events" (webhook event streams) and "Retrieve Meeting and Subscribe Events" (event subscriptions). "High-Volume Meeting Platform" supplies concrete fallback patterns for distributed meeting creation and event processing.

*Shipping.* "Testing and Development" offers local testing patterns, mocks, and safe development loops. "Marketplace Publishing" prepares an app for Marketplace review, and "Enterprise App Deployment" covers deploying, governing, and operating integrations at enterprise scale.

*Operations.* After launch, "QSS Monitoring" tracks Zoom quality statistics and performance indicators, "Minutes Calculation" computes usage and minute metrics, and "Usage Reporting and Analytics" collects and analyzes reporting data. The team sets aside three client-oriented guides until it adds an SDK app: "HD Video Resolution", "SDK Size Optimization" (smaller bundle/runtime footprint), and "SDK Wrappers and GUI".